An agent built on the Claude API runs for hours, and its latest response shows only 4K input tokens. The history has not vanished: the prompt cache served the rest. Measuring the real prompt size means adding the uncached, cache-written and cache-read counts, that is `input_tokens + cache_creation_input_tokens + cache_read_input_tokens` from the `usage` object. The small number came from `input_tokens`, which covers uncached tokens alone, so check the sum instead.